Two services at a film-script coverage company send the same non-streaming request to Claude Opus 5 with `max_tokens` set to 30,000. The Java service sends it and waits. The Ruby service fails at once with `ArgumentError`.

The refusal comes from the SDK, since the Claude API has no such rule. Without streaming, five SDKs refuse a value over 21,333:

- Python raises `ValueError`.
- TypeScript raises `AnthropicError`.
- Ruby raises `ArgumentError`.
- Go returns an error when `MaxTokens` is over the threshold.
- Rust gives an error.

The C#, Java and PHP SDKs and the CLI never refuse for the models listed in Claude models. They raise nothing, and the request runs until its timeout.

The Ruby team can stream the request and get one complete message from the stream, or keep `max_tokens` at 21,333 or lower.